**Operator briefing: Claude apps gateway and self-hosted runner changes in Claude Code 2.1.318**

This briefing is for teams that run the Claude apps gateway or a self-hosted runner for Claude Code.

**Gateway: cross-account roles.** Upstreams of the `mantle` kind gained `assume_role` in 2.1.318. It serves two purposes: using a role that lives in another AWS account, and attributing AWS cost to each developer.

**Gateway: logs.** The gateway now logs a warning when the Google access token from a federation (`external_account`) credentials file is about to expire. Its hints about `listen.trusted_proxies` were also reworded. They now advise listing only a proxy that itself adds the connecting address to `X-Forwarded-For`.

**Runner: spawn reason.** The orchestrator's spawn-runner hook now finds `CLAUDE_RUNNER_SPAWN_REASON` in its environment. The variable says why Anthropic sent the request, with values such as `runner_lost` and `resumed`. When Anthropic sent no reason, the variable is unset.

**Runner: log format, action needed.** Two of the orchestrator's log lines changed:

- `ok session=…` used to print only at debug level, on stderr. It now prints at every log level, on stdout, and carries `reason=…` after `jti=…`.
- `nack session=…` now ends its fields with `reason=…`, placed after `retryable=…`.

Scripts that match the text `retryable=true:` or `retryable=false:` need updating for the new `nack` format. The move of the `ok` line from stderr to stdout also matters to anything that reads only one of the two streams.